**Why Claude for Desktop shows no MCP elements**

The Model Context Protocol (MCP) UI elements stay absent from Claude for Desktop until one or more servers have been configured properly. To launch a server, the app needs its name, the program to run and the arguments for that program. The program goes in `command` and the arguments in `args`, both nested under the server's name. These named entries belong under the `mcpServers` key of `claude_desktop_config.json`, as in this Windows entry for a Java-launched weather server.

```json
{
  "mcpServers": {
    "weather": {
      "command": "java",
      "args": [
        "-jar",
        "C:\\PATH\\TO\\PARENT\\FOLDER\\weather\\build\\libs\\weather-all.jar"
      ]
    }
  }
}
```